**Archive Agent (Claude API, beta)**

Archive Agent is an endpoint of the Claude API that archives one Managed Agents agent. It is called with the HTTP method POST, and the ID of the agent goes into the path:

```
POST /v1/agents/{agent_id}/archive
```

The endpoint is listed in the beta part of the Claude API reference. A successful call returns the agent as a `BetaManagedAgentsAgent` object.